Code w/ Claude 2026 Tokyo ran its sessions primarily in English. Some sessions were presented in Japanese, and the agenda marked which ones. Live simultaneous interpretation was available in both directions throughout the event. Office hours were held in English, and attendees had to sign up for them in advance. Demos ran all day, and people could drop by for one between sessions.